**Q: My Zoom Video SDK bot will run in Docker. I'm guessing the container has no sound hardware, so I need to substitute virtual devices. Is that the approach?**

That's the approach. The Zoom plugin's Video SDK for Linux guide identifies the problem with headless Linux, such as Docker or WSL, as having no physical audio devices. Its solution is a virtual audio speaker for receiving audio and a virtual mic for sending it. Set both on the session context, along with `audioOption.connect = true`, before you join the session:

```cpp
session_context.virtualAudioSpeaker = new MySpeaker();
session_context.virtualAudioMic = new MyMic();
session_context.audioOption.connect = true;
```

`MySpeaker` implements `IZoomVideoSDKVirtualAudioSpeaker`, and `MyMic` implements `IZoomVideoSDKVirtualAudioMic`.